**Q: Am I right that with the Claude Code Discord plugin the assistant can react to anyone's message but can only edit the bot's own?**

Yes, that's how the two tools differ. The `react` tool adds an emoji reaction to any message, identified by its ID. Unicode emoji work directly, while custom emoji have to be given in the `<:name:id>` form.

The `edit_message` tool is narrower: it works only on messages that the bot itself sent previously. It is useful for progress updates, where the bot first posts "working…" and later edits that message to show the result.